**`/api/annotations` (Grafana HTTP API)**

`GET` on this path lists annotations. Its parameters are `from` and `to` in millisecond epoch, repeatable `tags` combined with AND, `type` (`annotation` or `alert`), `dashboardUID`, `panelId` and `limit`, which defaults to 100. There is no `page` parameter. `POST` creates an annotation, and leaving out the dashboard makes it global. The grafana-api skill in `anthropics/claude-tag-plugins` gives this body, in which `timeEnd` is optional:

```
POST /api/annotations
{"time":<ms>,"timeEnd":<ms opt.>,"tags":[],"text":"...","dashboardUID":"...","panelId":N}
```